Two similarly named products bring Claude and Microsoft 365 together, and each is set up on its own. An agency that wants the add-in for Word, Excel, and PowerPoint is looking for Claude for Microsoft 365. One that wants Claude Desktop to read and search mail, calendars, and OneDrive or SharePoint files is looking for the Microsoft 365 connector, configured on the **Microsoft 365** card of the Claude for Government Config page.